When a user wants Zoom to be reached through tool calls rather than solely through deterministic API code, the partner-built Zoom plugin for Claude has a skill for the case. The client making those tool calls can be Claude or any other MCP-capable client. In its frontmatter, the metadata block that opens the skill's `SKILL.md`, this line appears:

```yaml
user-invocable: false
```

The skill carrying that setting is `design-mcp-workflow`, found in the anthropics/knowledge-work-plugins GitHub repository.